A prompt or tool call travels to a Claude Enterprise organization's AI security server, the server decides allow or deny, and that decision returns before Claude handles the content. This out-and-back exchange is the verdict round trip, the mechanism behind Inference hooks. What a returned deny does depends on the **Mode** setting while **Enforce verdicts** is on. In **Shadow mode**, the server still receives data and returns verdicts, but a deny blocks nothing. When **Mode** is **Allow the request** or **Block the request**, a deny blocks the request.